# Briefing: How the Claude Code Discord Plugin Stores and Applies Its Settings

**One file.** The Discord plugin from Anthropic's claude-plugins-official repository keeps all access state in `~/.claude/channels/discord/access.json`. The `/discord:access` skill commands are what edit it.

**Live updates.** The plugin's MCP server reads the file again for every inbound message. A change therefore applies without a restart.

**Static mode.** Setting `DISCORD_ACCESS_MODE=static` pins the config to what was on disk when the server booted. Pairing, the default flow for approving unknown DM senders by code, depends on runtime writes and is unavailable in this mode.

**Inspecting state.** `/discord:access` on its own prints the policy, the allowlist, pending pairings and enabled channels.

**Changing keys.** The form `/discord:access set <key> <value>` covers `ackReaction`, `replyToMode`, `textChunkLimit`, `chunkMode` and `mentionPatterns`.

**An example key.** `mentionPatterns` holds case-insensitive regexes that count as a mention of the bot. It matters in server channels where `requireMention: true` is in force. There, a regex match is one of three triggers, alongside a reply to one of the bot's recent messages and a structured `@botname` mention entered through Discord's autocomplete. This command sets up a nickname trigger:

```
/discord:access set mentionPatterns '["^hey claude\\b", "\\bassistant\\b"]'
```

In the file, the key is an array of strings, shown here with a single pattern:

```jsonc
"mentionPatterns": ["^hey claude\\b"]
```